**The `skills` field of a Claude Code subagent**

The `skills` field lists skills for a subagent, an agent that runs its own loop in isolated context in Claude Code. The full content of every listed skill loads into the subagent's context at launch, rather than on demand. The list does not limit the subagent: it can still discover and invoke unlisted project, user, and plugin skills through the Skill tool.